**Q: One of my tools takes ages to finish. As far as I know, Claude's Messages API has to sit idle until I return the result. Any way around that?**

There is: async tools, a feature of the Messages API. Your application answers the slow tool call right away, before the real output exists. Claude then keeps working. When the tool finally completes, you send its result. For example, if Claude calls a slow report-generation tool, you can respond to the call immediately, let Claude continue with other parts of the task, and deliver the report once it is ready.